To avoid "tampering" with a running chat, a real estate listing assistant starts a brand-new conversation whenever it changes Claude models, and agents have to describe the property again. The developer believes that a different model name counts as altering the history.

That restart is unnecessary on the Claude API. With preserved thinking, the `signature` on a `thinking` block covers a conversation record, and the prefix check verifies that the conversation before the block is unchanged. The request's `model` field is not part of that record. Changing it is not an edit, so a model switch by itself never fails the prefix check. The app can resend the same `messages` with a new `model` value.

A separate model check still decides whether the new model can read the earlier blocks. Moving from `claude-fable-5-1` to `claude-opus-5`, for example, leaves Claude Fable 5.1's reasoning out of that call.